# Design note: how much protection each Claude Science permission gives up

On a machine connected to Claude Science, the sandbox limits which files and sites code can reach. Several choices loosen or skip those limits.

**Allowing a named site.** When sandboxed code can't reach a site, you ask Claude to allow that one. Confirmation isn't guaranteed: in **Auto** mode, or after you chose **Always allow** for an earlier site, Claude can allow sites without checking with you.

**Allowing any website.** Telling Claude to "allow any website" opens HTTPS sites for the chat with no need to name them. Code can then send any file it can read to any site, and some of your organization's internal sites become reachable. Where the machine's admin limits sites, or Claude Science uses your organization's proxy, request permitted sites one at a time instead.

**Read and write file access.** On a Linux machine connected with remote control, accepting the change of **File access** from **Read-only** to **Read and write** applies to every chat on that machine. Most of your folders become changeable without further prompts, and there is no undo. Code could also leave a file that later runs as you, outside the sandbox. To withdraw the permission, ask Claude to set **Read-only**, and expect running code to keep its ability to change files until it stops.

**Connecting over SSH.** This method, available for Linux machines and Apple silicon Macs, puts no sandbox around shell commands. They run as you, so Claude can do anything you can, changing and deleting files included. **Auto** mode skips the prompt for each command and has an automated safety check review the command before it runs.